**Are bash results cached automatically, like code execution results?**

*Both tools run code, so I assumed the Claude API handles them the same way for prompt caching. Does the bash tool get its own automatic cache breakpoint?*

They fall into different categories. Bash is a standard client tool, and it has no special interaction with prompt caching. The automatic breakpoint you have in mind is for server tools such as web search, web fetch and code execution: when a request has at least one `cache_control` marker, the API places a 5-minute breakpoint on the server tool result.

For bash, cache as you would with any client tool. Set your own `cache_control` markers, for example on the last entry in `tools` to cache the tool definitions.